An association planner named Graham is preparing a virtual summit with 800 attendees divided among 70 roundtables, and he needs to know whether his Zoom account can hold that. The Zoom plugin's breakout rooms reference lists two capacity tiers for breakout rooms. A Standard account allows up to 50 rooms and 500 total participants. With the Large Meeting Add-on, the limits rise to 100 rooms and 1,000 total participants. Graham's plan exceeds the Standard tier on both counts, since 70 rooms is more than 50 and 800 people is more than 500. It fits within the Large Meeting Add-on's figures, so he either needs the add-on or has to shrink the event to 50 rooms and 500 participants.